**`/deadlines --complete`**

`--complete` marks a deadline as done in the `/deadlines` skill of the legal-clinic plugin (anthropics/claude-for-legal). It sets two fields on the entry:

```yaml
status: completed
completed_date: [today]
```

The skill instructs Claude to confirm with the student that the actual work is done and has been filed or submitted. After completion the deadline drops out of active reports, but the entry remains in the ledger file `deadlines.yaml`.